Versions of the code execution tool that predate `code_execution_20260120` cannot share a Claude API request with newer web tools. Code execution is the server-side tool that lets Claude run code in a sandboxed container. If the `tools` array also holds a web search or web fetch tool dated `_20260209` or later, the API rejects the older code execution version. The accepted choice in that combination is `code_execution_20260120` or any later version, as in this pairing:

```json
[
  { "type": "web_search_20260318", "name": "web_search" },
  { "type": "code_execution_20260120", "name": "code_execution" }
]
```